**The next-steps decision tree in `/policy-redraft`**

`/policy-redraft`, a skill in the regulatory-legal plugin of Anthropic's claude-for-legal repository, ends its memo with a next-steps decision tree, a numbered list of options for the user to choose from. The skill tells Claude to customize the options to what the redraft actually produced. If the rule status is unverified, option 2 (get more info) moves up. If the policy owner isn't set, option 3 (escalate) gets specific.